Artifacts shown in Claude Desktop and in claude.ai are served from origins matching `*.claudeusercontent.com`. These origins are among the Anthropic CDN hosts that deliver application code and user content to both apps, and another such host is `assets-proxy.anthropic.com`. A network team building an allowlist for the Desktop app or for claude.ai in a browser needs both names, since blocking the CDN hosts can stop the apps from loading.